File edits, research and planning are low-cost and reversible, while generating a paid video is a cost-bearing action. That distinction decides what happens when Claude Code's auto mode, with its instruction to "minimize interruptions, prefer action over planning", meets a job that spends credits. The QuickDesign skill in anthropics/claude-plugins-community holds that auto mode is meant for the first kind of work, that its own confirmation gates for paid generation are not bypassed, and that the skill's rules come first wherever an action costs the user.